Mateo, an operations engineer, wants to script his organization's outside storage setup for Claude in PHP. He also wants an alert when that storage stops working or comes back, so that nobody has to check by hand.

Anthropic PHP SDK version 1.13.0 (2026-11-23) added both pieces. External Storage joined the Admin API beta, so his scripts reach it as a beta feature. The release also added webhook events for external storage failure and recovery. A webhook is a notification sent to an endpoint that Mateo runs, so his handler can open an incident on a failure event and close it on a recovery event.

If his team submits batch jobs, one more change applies: version 1.13.0 added an error code to Message Batches creation.